# Semgrep's path into AI-powered security, in stages

Semgrep is a small North American cybersecurity company. Anthropic's case study of it gives no dates, but it describes a clear sequence.

**Starting point.** Semgrep already had a fast, deterministic code analysis engine and a rule syntax friendly to large language models (LLMs). The case study presents these as the foundation for AI-powered application security, since they preserve precise pattern matching while AI contributes an understanding of code context.

**First breakthrough.** Staff Engineer Bence Nagy recalled testing whether an AI model could separate real leaked passwords from harmless placeholders like `password=REPLACE_PASSWORD_HERE`. Traditional tools flag both. AI sorted genuine risks from false alarms accurately, and Semgrep began exploring AI across its whole platform.

**Features at the time of the case study.** Claude in Amazon Bedrock powers many of Semgrep's AI-assisted features, helping developers detect, filter and fix vulnerabilities with fewer time-wasting false positives. A variety of LLMs, Claude included, drive features that reach past alert filtering. Breaking change analysis opens upgrade PRs stating whether a dependency version bump is safe or calls for refactoring. File sensitivity classification raises issues in high-risk components such as auth or payments above low-risk ones. Rule-writing turns natural-language instructions into deterministic Semgrep rules.

**Outlook.** Semgrep envisions AI both creating and securing software. Co-founder Drew Dennison said: "As software development becomes more accessible, less experienced engineers will generate more AI-written code. How do we keep that code secure? We need security tools embedded directly in the AI's generation process, plus verification systems to audit code in the chain of thought."